**Worked example: logging an intermittent FMLA leave with log-leave**

The log-leave skill in Anthropic's claude-for-legal employment-legal plugin ships with this example invocation:

```
/employment-legal:log-leave
Sarah (Sr. Engineer, works in California) just started FMLA today for a
serious health condition. Intermittent. No designation sent yet.
```

The command works with no text after it, but here the user has added a description. It names the employee and role, gives California as the jurisdiction, sets today as the start date and identifies the leave as FMLA. That is one of four types the skill asks about, the others being state leave (specifying which state), USERRA and ADA accommodation.

Claude's next job after looking up the entitlement is to compute the first upcoming deadline. The skill gives three cases. When the designation notice has not been sent, the deadline is 5 business days from the leave start. When medical certification has been requested but not received, it is 15 days from the request date. When both have been sent and received, the next deadline comes at 75% exhaustion. Sarah's designation notice has not gone out, so her first deadline is 5 business days from today.

Claude then writes the entry to the leave register, the YAML file of logged leaves, and confirms using this template:

> "Logged. [Employee/Role] — [Leave type] — [Jurisdiction] — started [date]. First deadline: [what it is and when]. Leave tracker will alert automatically."

For Sarah, the slots would hold her name or role, FMLA, California, today's date and the designation deadline.